An exit code of 2 on the very first run of a Claude app eval built from the claude-api skill's `runner-scaffold.mjs` is expected behavior. The runner is waiting for a person to approve the harness before it proceeds. A coding agent that meets this exit leaves the step to the human user, who runs the scaffold one time with `--approve-harness`. The mechanism behind the stop is called the harness-integrity gate.